A support engineer at an online fitness studio keeps getting reports that something in the video class works on one member's machine and not on another's. He wants a list, per device, of what is and is not available. The Zoom Video SDK for Web provides it through `ZoomVideo.checkFeatureRequirements()`, which checks feature support. The Zoom plugin for Claude, partner-built and published in Anthropic's knowledge-work-plugins repository, documents its return value as a `SupportFeatures` object with three fields. `platform` is a string of browser/platform info, `supportFeatures` is a string array of supported features, and `unSupportFeatures` is a string array of unsupported ones. Note the capital S in the middle of that last name.

```typescript
const features = ZoomVideo.checkFeatureRequirements();
console.log(features.platform);
console.log(features.supportFeatures);
console.log(features.unSupportFeatures);
```